Colleagues keep telling the analytics bot in chat that it picked the wrong table, and a product analyst notices that nobody ever updates the documentation afterward. Anthropic's data team closes this loop for its Claude analytics agent with what it calls active correction harvesting. A scheduled agent scans stakeholder channels every few hours for correction language, meaning phrases like "that's the wrong table." It then drafts a one-line fix to the relevant reference doc and opens a pull request (PR) tagged to the domain owner. The same corrections also feed back into the offline eval set, the team's collection of question and answer pairs for testing the agent. As described in the team's June 2026 article, one stakeholder complaint can therefore lead to both a documentation fix and new test material.